**Tomorrow we run our Claude API eval on the full set for the first time, and prompt tuning starts next week. Where do audits belong on that schedule?**

Your schedule contains both points that call for another run of the eval health checklist, the review of task design, harness design, metrics hygiene, grader design and signal. The first is before the first full paid pass, so run it before tomorrow's job. The second is before round 1 of a hillclimb, the iterative tuning in which the eval's scores decide which changes are better, so run it again before next week's work begins. Both runs apply whether you built the eval yourself or inherited it from someone else.